**Cosign came back clean on an MCP tunnel image, yet a colleague says it might be an old version. How could both be true?**

A valid signature tells you that Anthropic's release workflow signed the artifact, and older releases were signed too, so they pass the same check. That's why the registry is the wrong place to look up what to deploy for a Claude Enterprise MCP tunnel. Go to the MCP tunnel releases page and copy the chart version plus three digests: one for the chart, one for `tunnel-gateway` and one for `tunnel-client`. Every digest begins with `sha256:`. Put those values into the cosign commands, and use the same ones later in your build commands.